Ninety seconds of reading, not twenty minutes of back-and-forth: that is the target for output handed to a startup CEO who faces a board meeting the next day. Meeting it means an agent must gather the relevant information and shape it into something the CEO can put to use. This scenario, with the participant cast as the CEO's chief of staff, frames the Chief of Staff Agent breakout exercise in the anthropics/agent-sdk-workshop repository.